Approximately 21,000 words of documentation, 6 production-ready validation scripts and 12+ working examples are the figures that a claude.com marketplace listing gives for one Claude Code plugin development package. The material supports developers who are creating agents, commands, hooks and MCP integrations. The package with these contents is plugin-dev, also called the Plugin Developer Toolkit.